Green shading for higher values and red shading for lower values, applied through conditional formatting, is how implied share prices are displayed in the sensitivity grids of one Anthropic valuation template. Within each grid, bold type identifies the cell for the base case, and 1-2 empty rows separate one grid from the next. These formatting steps are part of the table setup in the `dcf-model` skill, which belongs to the model-builder plugin in the anthropics/financial-services GitHub repository.